**Q: I registered a webhook callback for MCP events and don't want it anymore. I heard these all time out by themselves, so can I just walk away?**

Only if the subscription has an expiry. Under SEP-3415 (the MCP Events extension proposal, created 2026-10-05), a webhook subscription created with `events/subscribe` runs under a TTL, a time-to-live that the client refreshes. There are two ways to end it. Call `events/unsubscribe` for immediate termination, or stop refreshing and let the subscription expire at its TTL. The exception is a no-expiry subscription: it won't lapse when you stop refreshing, so it has to be unsubscribed explicitly.